`overloaded_error` is an error event that a Claude API streaming response can send during periods of high usage. Its counterpart in a non-streaming context is the HTTP 529 error code. The Claude documentation used as the knowledge base for the Claude Cookbook guide "Retrieval augmented generation" (published July 2, 2024) described the event, the condition that triggers it and the matching status code in this way.